**Q: With NVIDIA OpenShell, what can the rules cover, and does the agent apply them to itself?**

The rules cover four kinds of things that an agent can reach: tools, files, network connections, and data. The agent is not the one applying them, because NVIDIA OpenShell enforces the rules outside the agent. Anthropic gave this description in its Sep 28, 2026 Claude changelog entry, which announced that OpenShell can be the runtime for self-hosted sandboxes in Claude Managed Agents, in public beta. A team running such a sandbox can use those externally enforced rules to limit what its agent can do.